"Claude 101" is the Claude Academy course on using Claude for everyday work. It begins with a first conversation and effective prompting, and it goes on to projects, artifacts, skills and connected tools. The course contains 13 lessons and 1 quiz, and its listed length is 2.5 hours.